**`message.uuid`, `client_request_id`, `tool_source` and `CLAUDE_CODE_OTEL_CONTENT_MAX_LENGTH`**

`message.uuid`, `client_request_id` and `tool_source` are attributes that Claude Code 2.1.214 (July 18, 2026) added to its OpenTelemetry log events. Their stated purposes were message-level correlation and tool provenance, meaning where a tool came from. The same release introduced `CLAUDE_CODE_OTEL_CONTENT_MAX_LENGTH`, which configured the 60 KB truncation limit applied to OpenTelemetry content attributes.